Account team confirmation is the gate in moving a customer to Enterprise Frontier Safeguards (EFS) when the platform marked that customer under only the zero data retention (ZDR) terms. On Claude Platform, the platform first finishes setting up its organization, including the EFS terms. It then has its Anthropic account team confirm that it can mark this customer for EFS, and it waits for the answer. The wait matters because the steps that follow end the customer's ZDR.